**Ruby version switching in Managed Agents cloud sandboxes: how?**

Source a script. Cloud sandboxes in Claude Managed Agents (beta) have Ruby 3.1, 3.2 and 3.3 installed, and the `ruby` command runs 3.3, the default. To work with 3.1 or 3.2, source that version's `use-ruby-*` script. The scripts are on `PATH`, so you don't have to hunt for their location.

Sourcing the script switches the current shell, so the commands that need the other Ruby version belong in that same shell. This differs from Python in the same sandbox, where each non-default version has its own command, such as `python3.12`.

Bundler and RubyGems are included for managing gems. These details hold for `cloud` environments; self-hosted sandboxes contain whatever your worker provides.